The default consumer intake in the `/legal-clinic:client-intake` skill of Anthropic's legal-clinic plugin is used when a law school clinic has no consumer template. It asks about the type of debt or dispute and about who is contacting the client and how, a point the skill marks as relevant to the FDCPA (Fair Debt Collection Practices Act). It also covers documentation such as contracts, statements and collection letters, whether anything has been filed against the client, and timeline urgency: answer deadlines, garnishment or judgment.